**Trust and sensitivity annotations in MCP: which group?**

Trust and sensitivity annotations in the Model Context Protocol (MCP), covered by proposal SEP-1913, are a topic that two Interest Groups have in common. One of them, the Tool Annotations IG, owns the design of the annotation model. The other feeds security requirements into that design, while the model itself stays out of its scope. That second group is the MCP Security Interest Group.